An operations director at a design agency has read an AI vendor's list of forbidden uses and confirmed that her team does none of them. She asks counsel whether the vendor is now cleared.

That list is an acceptable use policy, or AUP, and it answers only half of the question. The `vendor-ai-review` skill in Anthropic's claude-for-legal repository says that AUPs "flip the frame": they tell the customer what it can't do, and they don't tell the customer what the vendor can do. An AUP says nothing about what the vendor may do with the agency's data or outputs.

The skill warns against letting a clean AUP review substitute for reading the data use and liability terms. If only an AUP is provided to `/ai-governance-legal:vendor-ai-review`, the skill has Claude ask for the full terms.